**The life cycle of an async subagent: spawn, status, collect, kill**

An async subagent is a helper that a lead agent creates during a run and that works concurrently with the lead. The Claude Cookbook recipe "Async multi-agent orchestration" (published June 8, 2026) demonstrates the pattern with the Anthropic Python SDK, `asyncio` and the model `claude-opus-4-8`. It has no domain task, so the order of tool calls is easy to see.

The order of the steps comes from a plain-language first user turn. The lead is told to spawn three helpers that sleep 1, 2 and 3 seconds, report "done, slept Ns" and wait for further instructions. It must then check that they are running, gather all three reports, dismiss the helpers and end with a one-line summary.

In the published sample run, Claude Opus 4.8 as lead turned those sentences into four stages:

1. **Spawn.** A single `create_subagents` call returned `spawned: helper1, helper2, helper3`.
2. **Status.** One `get_status({})` call followed and listed all three helpers as `active`. The spawn tool returns immediately and the helpers keep running in the background, so none had finished yet.
3. **Collect.** The lead called `wait_for_message({})` three times. Each call came back with `woke: new messages` and delivered one report, since the helpers' sleeps ended at different times.
4. **Kill.** The helpers had been told to wait for more instructions, so the lead dismissed them explicitly:

```
kill_subagents({'subagent_ids': ['helper1', 'helper2', 'helper3']})
→ cancelled: helper1, helper2, helper3
```

These tools are defined by the recipe itself and run client-side in Python. The lead's final answer confirmed that all three helpers were spawned, seen as active, heard from and dismissed.